An employee whose employer holds rights over intellectual property that includes their contributions has three routes in the Anthropic Terraform project. The employer may have given permission to contribute on its behalf, waived those rights for the contributions, or executed a separate Corporate Contributor License Agreement (CLA) with Anthropic, PBC. The contributor represents that one of these holds, and also that they are legally entitled to grant the license, under section 4 of the project's Individual CLA v2.2.